**Q: My habit in Claude Code is to run `/reload-plugins` after every install, and to assume "plugin not found" just means my marketplace catalog is old. Still right?**

Both habits predate Claude Code 2.1.221 (August 4, 2026). That release changed `/plugin install` so that it refreshes a stale marketplace catalog and retries before it reports a plugin as not found, which means the refresh has already been attempted by the time you see that message. It also changed plugins installed from `/plugin` to activate immediately when that is safe, instead of always requiring `/reload-plugins`. Keep the condition in mind: immediate activation happens only when safe, so `/reload-plugins` can still be needed in the other cases.